**I generated a token with `claude setup-token`, and it comes from my Claude account. Why does Remote Control complain that it "requires a full-scope login token"?**

Long-lived tokens, whether from `claude setup-token` or supplied through the `CLAUDE_CODE_OAUTH_TOKEN` environment variable, can't establish Remote Control sessions. Claude Code shows "Remote Control requires a full-scope login token" when you're authenticated with one. To fix it:

1. Remove `CLAUDE_CODE_OAUTH_TOKEN` from your shell environment or from the `env` block of your settings file.
2. Run `claude auth login`.
3. Restart Claude Code.